**Trusting GitHub Actions tokens from the command line**

To have Anthropic trust GitHub Actions as an OIDC issuer for workload identity federation, an administrator first needs an OAuth access token with the `org:admin` scope, obtained from `ant auth login --scope org:admin` or a workload identity federation rule. An Admin API key will not work. That OAuth token is what goes in the bearer header below, even though the shell variable is called `ANTHROPIC_API_KEY`:

```bash
curl https://api.anthropic.com/v1/organizations/federation_issuers \
    -H 'Content-Type: application/json' \
    -H 'anthropic-version: 2026-10-21' \
    -H "Authorization: Bearer $ANTHROPIC_API_KEY" \
    -d '{"issuer_url": "https://token.actions.githubusercontent.com", "name": "github-actions"}'
```

The Claude API method being called is Create Federation Issuer.